Fetching the transcript of a Claude Code or Cowork session through the Compliance API does not call for a new kind of credential if your Claude Enterprise organization already holds the right one. An Admin API key can read the Activity Feed of events, but it is not the key type that session endpoints accept. Both listing users' sessions in Claude apps and agents and retrieving their transcripts need a Compliance Access Key with the relevant scope, and an existing one works.